**Claude Tag notes for one-to-one direct messages**

Claude Tag keeps separate notes for each one-to-one direct-message conversation in Slack. These notes are stored with the workspace and not with the user's Claude account. That storage location determines when they are removed: they are deleted when an Owner disconnects the workspace. A user who disconnects their own Claude account in Slack does not delete them by doing so.